**Forum thread: "Where do I register my own tool?"**

**dkovacs:** We run Claude Managed Agents with a self-hosted environment, so tools execute on our hosts. I exported our `sk-ant-oat01-...` key as `ANTHROPIC_ENVIRONMENT_KEY` and start the worker with `ant beta:worker poll --environment-id env_... --workdir /workspace`. Now I want a tool that looks up build records. Which flag adds it?

**lin_h:** None does. The `ant` CLI worker is fixed at `bash`, `read`, `write`, `edit`, `glob` and `grep`. Custom tools call for the SDK worker, which is the primary path anyway. Memory stores are the other reason to move, because the CLI worker does not mount them.

**dkovacs:** So I switch to Python and construct an `EnvironmentWorker`?

**lin_h:** That class runs the built-in toolset by default. To add or replace tools you go one level lower. Build an `AgentToolContext(workdir=, client=, session_id=)`, hand it to `beta_agent_toolset(env)` (the TypeScript name is `betaAgentToolset(env)`), and pass the resulting tools to `tool_runner()`. Mind the order of one step: upgrade the SDK that serves your custom tool before you set `auto` or `always_ask` on it.

**dkovacs:** Our agent has skills attached. Do I lose those at the lower level? I was going to fetch them in a setup script.

**lin_h:** You keep them as long as the context gets both `client` and `session_id`. It then downloads each skill into `{workdir}/skills/<name>/`, and that finishes before tool calls begin. With your directory, a skill named `triage` ends up in `/workspace/skills/triage/`. The SDK marks downloaded skill files executable, as the CLI already does for you. If you go with the setup script, permissions become your job.